The security monitoring rule for an airline's crew-scheduling assistant looks back 15 minutes, like every other rule the team copied it from. It is meant to alert when someone at Anthropic views the assistant's Claude API messages, yet it missed an entry that later showed up.

Access Transparency is not a real-time channel. Its `anthropic_access` and `cmek_preserve` events reach the Compliance API Activity Feed within 2 business days of the access or preservation they record. SIEM alerts and scheduled exports need a lookback window of matching length.

Two timestamps matter. `accessed_at` is when the access occurred, and `created_at` is when Anthropic recorded the event. These events don't follow the feed's usual 1-minute indexing lag and can become visible up to 2 business days after `created_at`. Polling by `created_at` window should overlap consecutive windows by at least 2 business days.